Suppose every Claude Code user on Amazon Bedrock should get the same Opus, Sonnet and Haiku versions rather than the built-in defaults. You assign an exact Amazon Bedrock model ID per model family. In PowerShell that looks like this:

```powershell
$env:ANTHROPIC_DEFAULT_OPUS_MODEL = "us.anthropic.claude-opus-4-8"
$env:ANTHROPIC_DEFAULT_SONNET_MODEL = "us.anthropic.claude-sonnet-4-6"
$env:ANTHROPIC_DEFAULT_HAIKU_MODEL = "us.anthropic.claude-haiku-4-5-20251001-v1:0"
```

Bash and Zsh use `export` with the same names and values. Together these settings are known as the `ANTHROPIC_DEFAULT_*_MODEL` variables, and setting them is how you pin a version.